**Which page does a customer encounter?**

People who use an application as its customers are shown a page for approval when that application is set up with Linked billing. This is called the approval page, and it belongs to the customer experience of Linked billing in Claude Platform OAuth. Developers should keep in mind that Claude Platform OAuth is prerelease software offered as a Beta Service and might not suit production use.